A staff engineer loves the coding agent she runs in her terminal and plans lunchtime sessions to get the sales directors using it too. Before booking a room, she asks whether anyone has tried this.

Cyera did, before it adopted Claude Cowork. Anthropic's case study says Claude Code had spread across most of Cyera's R&D organization, and the engineers driving that adoption began teaching go-to-market leaders to install it. A few took to it, but most stalled at the command line. Joe Tustin, Cyera's Principal Technologist for Applied AI, said non-technical colleagues learned to navigate directories, "but they were uncomfortable to run commands and connect to Snowflake through an API. These were all new things for them." Cyera kept Claude Code for R&D and gave everyone else Claude Cowork.